**Our organization set a custom data retention period for Claude chats. Does it expire members' memory too?**

Yes, provided the period covers chats and the new unified Claude experience is on for your organization. Under those conditions, a memory entry that has gone without an update for longer than the period gets deleted, and an entry can also lose some parts while keeping the rest. Entries saved before you set the period are included, and pausing memory doesn't suspend the rule.

Project memory is the exception. It's deleted when its project is deleted. As with chats, Anthropic may retain content flagged by its trust and safety systems or content the law requires it to keep.